The SaaS example for the contract-review skill in Anthropic's Small Business plugin responds to a too-low vendor liability cap (three months of fees) by recommending a higher one. It advises asking for a cap at 12 months of fees paid, or a fixed floor for data security incidents. Its suggested language reads: "Vendor's total liability shall not exceed the greater of (a) fees paid in the twelve (12) months preceding the claim or (b) USD 50,000 for claims arising from data security incidents."